Managed Agents with `search_result` blocks, which return your retrieved text to an agent through tool results, is listed on two cloud provider platforms: Claude Platform on AWS and Claude Models on Google Cloud (Anthropic managed). The combination is not listed for Amazon Bedrock, Amazon Bedrock (bedrock-runtime), Claude Models on Google Cloud (Google managed) or Microsoft Foundry, where search results appear under the Messages API only.